# Briefing: why Curative pursues small medical practices

**The company.** Curative sells health insurance to employers. In-network care carries $0 copays and $0 deductibles, on the condition that the member has completed a Baseline Visit. Fred Turner, Isaac Turner and Tami Wilson-Ciranna founded it in 2020 as a lab startup, which by its own internal estimates handled 10% of all US COVID-19 tests. The health plan followed in 2022.

**The strategy.** One of Curative's core strategies is signing smaller providers that larger networks have often overlooked. The work is done by Gwen, an agent built on Claude that negotiates provider contracts.

**The cost behind it.** Anthropic reported on November 10, 2026 that each contract took about 20 million tokens to complete, roughly a tenth of the original cost, and that these efficiencies enable the strategy. "The agent will happily give you the same level of attention whether you are a large hospital system or if you're a solo provider," said Fred Turner, the CEO.

**What a practice sees.** A practice that submits the form on Curative's website gets a reply from Gwen with proposed rates. Gwen researches the practice first and draws on two inputs: a claims data set Curative purchased and the price-transparency files payers must now publish. The practice is shown that market rate data during negotiations. Practices that Gwen approaches itself take more persistence, and some replies come after the fourteenth email and the ninth fax.

**The CEO's argument.** Turner believes faster contracting helps small practices stay independent. "If you start a medical practice and it takes three months to get in network and credentialed, you're just not getting paid for three months," he said.